Six `deployment.*` values describe changes to a scheduled deployment in Claude Managed Agents webhooks:

- `deployment.created`: the deployment was created.
- `deployment.updated`: its properties changed, for example an edited schedule.
- `deployment.paused`: it was paused.
- `deployment.unpaused`: it was unpaused, and the schedule resumes.
- `deployment.archived`: it was archived.
- `deployment.deleted`: it was permanently deleted.

`deployment.archived` has more than one origin. It fires when the deployment is archived directly, and it also fires as a result of the agent being archived or deleted.